A writing app shows a dropdown with models grouped by family, and the developer builds the groups by searching each ID string for words like "opus". The Claude Models API has a field intended for this job: every model in its response carries `line`, which names the model line it belongs to. Claude Opus 4.5 and Claude Opus 4.6, for instance, both report `opus`.

Read `line` rather than inferring it from `id`. Two cases need handling. A model that belongs to no line has `line` set to `null`, and Anthropic might add lines, so the values shouldn't be treated as a fixed list. This Python snippet groups already-parsed model entries without assuming either:

```python
groups = {}
for model in models:
    key = model["line"] or "other"
    groups.setdefault(key, []).append(model["id"])
```